**Local MCP servers in Claude Code: inside the sandbox or not?**

Outside. When Claude Code uses a local MCP server, that server isn't bound by the file, host, or credential limits of your organization's Bash sandboxing policy. Bash sandboxing is the operating-system restriction on where Claude's shell commands can write and which websites and servers they can reach, and local MCP servers are among the programs it leaves uncovered. For example, the managed list of allowed hosts in your sandboxing policy doesn't restrict what a local MCP server connects to. The control meant for local MCP servers is managed MCP, which administrators handle separately from the sandboxing policy.